**Fork handling in the Claude Security plugin's GitHub Action**

The GitHub Action of the Claude Security plugin for Claude Code runs the plugin's pull request review, which Anthropic announced in beta on November 24, 2026. For pull requests that come from forks, the Action's job fails by default. Anthropic describes that failure as the default behavior of the Action for such pull requests.